**Request interception in a browser toolset driver (Anthropic Python SDK)**

A driver for `browser_toolset_20260801` (used through `client.beta.messages`) should intercept the browser's requests itself. The toolset does not expose the `url_policy` option, so keep your own reference and call it from the request handler as `self._policy(BetaURLContext(), url)`. An async policy refuses nothing unless it is awaited. Abort the request on any exception. When you refuse a navigation that a page started, report a `BetaNavigationRefused()` state change.

```py
def __init__(self, backend, **options):
    super().__init__(**options)
    self.backend = backend
    self._policy = options.get("url_policy")  # assumes a url_policy was passed

def _allowed(self, url: str) -> bool:  # your helper for the request handler
    try:
        self._policy(BetaURLContext(), url)
    except Exception:
        return False  # abort the request
    return True
```